No version of the `anthropic` Python SDK can revive a retired Claude model: a request pinned to one fails with a 404 whether it comes from 0.x or 1.x. Projects that never left the Text Completions API usually have this problem, since they tend to name `claude-2.x` or `claude-instant-*`. Porting them to `client.messages.create()` therefore includes a model decision. Keep the model if it is still served, and if it is not, use `model="claude-opus-5-6"`. Prompts written in the completions era need checking against the replacement, because a call that runs has not yet been validated.